A veterinary practice manager, Tom, needs to move a supplier meeting and write to the supplier about it. His usual method is to copy calendar entries and email threads into a chat window by hand.

A direct message (DM) with Claude in Claude Tag removes the copying. In a DM, Claude runs on Tom's own Claude account with his own connectors, the links between that account and his tools, so it can read his calendar, email, and files. Tom can ask it to check his week, read the supplier's last message, and draft a reply.

One caution comes with that access. Anything Claude does in those tools is done under Tom's name. He should read the draft and check the proposed calendar change before he lets Claude send the email or alter the entry.